**Rotating CMEK key material for a Workspace**

When it is time to rotate the key material that encrypts a Claude API Workspace's stored data, do it at the cloud provider: rotate the underlying key on your cloud KMS. Attaching a fresh customer-managed encryption key (CMEK) in place of the old one is ruled out, since a key attached to a Workspace can't be detached or replaced. The identifier that ties the Workspace to its key configuration is unchanged by the rotation, and that identifier is `external_key_id`.